**Glossary: field names in Claude Platform's Rate Limits API responses**

The Rate Limits API, part of the Admin API, has an organization endpoint (`/v1/organizations/rate_limits`) and a workspace endpoint (`/v1/organizations/workspaces/{workspace_id}/rate_limits`). Identifiers below come from sample responses.

**`data` and `next_page`.** Both endpoints wrap their results the same way: `data` is the array of entries, and `next_page` sits beside it.

**`type` (on an entry).** Organization entries say `"rate_limit"`, and workspace entries say `"workspace_rate_limit"`.

**`id`.** This field identifies an organization entry, for example `rlt_016qriyigbdebqkzhMujdHkX`. Workspace entries have `workspace_id` and `rate_limit_id` in its place.

**`rate_limit_id`.** In the samples, this workspace field repeats the `id` of the matching organization entry. The "Claude Opus 4.x" override carries `rlt_016qriyigbdebqkzhMujdHkX`, the same string as the organization's entry for that group.

**`group`, `models`, `limits`.** These three fields occur on both kinds of entry. The `group.id` offers a second way to match: `rlg_01Kd5wMv8nSq2LcXy6tRfJ4b` marks "Claude Opus 4.x" on each side. A group's `id` is the same in every organization and never changes, while the entry's own `id` differs per organization.

**`org_limit`.** Each limiter in the default workspace response reports the organization-level value for the same limiter here, so one response is enough to compare an override with the organization's number. It is `null` if the organization has no configured limit for that limiter type.

**`source`.** This object says where `value` comes from. The default workspace response lists overrides only, so it always reads `{"type": "workspace"}` there.

A complete workspace limiter has four fields:

```json
{
  "type": "requests_per_minute",
  "value": 1000,
  "org_limit": 4000,
  "source": { "type": "workspace" }
}
```